The backend of a ticket-resale marketplace is written in TypeScript, but the only example its developer has seen for looking up Claude model details is in Python. She wonders whether the method names differ and whether she must write her own loop for multiple pages.

Neither is a concern. The TypeScript SDK exposes the Claude Models API, which returns live data on each model's limits and features, under the same method names as the Python SDK. `models.retrieve` fetches one model by ID, as in `client.models.retrieve("claude-opus-4-8")` for Claude Opus 4.8. `models.list` covers all models, called as `client.models.list()`.

Paging carries over too. In the TypeScript SDK the list call auto-paginates on iteration, just as the Python one does, so iterating over its result goes through the models without any hand-written page handling.